`workspaceVmDiskSizeGB` sizes each user's disk for Claude's working files in Claude Desktop on third-party (3P) deployments. When an administrator raises it, an existing disk keeps its files. The disk grows the next time the workspace virtual machine (VM) starts with at least 5 GB free on the device. Setting the key to 10 stops the enlarging of disks. Removing the key has an added effect: it also turns off space reclaiming.